A video game studio uses Claude to write dialogue for background characters. One of its teams calls the Claude API directly, a second works through AWS, and a third through Google Cloud. The platform lead wants request traces from all three and asks whether this relies on a beta feature anywhere.

It does not. OpenTelemetry export, in which the API sends spans (records of each model request and each tool use it runs) to an observability platform, is stable on these three platforms:

- Claude API
- Claude Platform on AWS
- Claude Models on Google Cloud (Anthropic managed)

On each, spans are received by adding a destination that names the observability endpoint and its credentials. Access differs: on Claude Platform on AWS the team signs in to the Console through the AWS Console, and on Google Cloud the IAM role decides who can add destinations.